**Why a gateway warns at startup or on a public request**

Gateway operators could see two new warnings starting with Claude Code 2.1.268 (September 10, 2026). One was triggered by traffic: the first request to come in from a public address produced a one-time warning, which did not repeat for each later request. The other was triggered by configuration and showed up when the gateway started. An operator who met that startup warning had left `access_control.allow_cidrs` empty.